**Q: I'm a cell biology postdoc deciding whether to set up Scholar Gateway in Claude. Is my field well represented, or is the collection mostly other subjects?**

Life Sciences is well represented. Scholar Gateway, Wiley's research connector for Claude, includes over 300 Life Sciences journals, and those journals cover over 900,000 research articles. A significant number of leading Life Sciences journals are among them.

The datasets as a whole cover key STEM (science, technology, engineering and mathematics) subjects, and the full collection holds more than 3 million journal articles. Scholar Gateway is in Beta and gives access to Wiley content only, so papers from other publishers fall outside its searches until additional publisher sources are added.